The unmodified Claude Code binary accepts sign-in from an end user with their own Claude subscription, and Anthropic's credential restrictions do not prevent this. The permission includes third-party platforms that host Claude Code under Anthropic's conditions for offering it in products. Unless mutually agreed otherwise, those conditions are agreeing to the Commercial Terms of Service, leaving the binary unmodified, and not paying for, reselling, or intermediating Claude usage for end users.